While upgrading a gateway to target the next revision of the Model Context Protocol (MCP), a platform engineer searches the `draft` specification for a feature his code calls and finds nothing. He needs to know whether he may keep relying on it and where its definition went.

SEP-2596, the MCP feature lifecycle policy created on 2026-04-17, names the state of such a retired feature: Removed. A Removed feature has been deleted from `draft` and will be absent from the next Current revision. It stays documented in the Final revision it last appeared in, where a Final revision is one that a later revision has superseded.

Implementations targeting that next Current revision MUST NOT depend on the feature, so he has to drop the dependency as part of the upgrade. To understand his old code, he can read that Final revision. The current MCP specification and changelog remain authoritative over SEP-2596.